An event-planning firm invites freelance photographers into some of its Slack channels as guests. The firm's systems administrator is moving Claude's Slack settings into Terraform and wants Claude to behave around those guests the same way afterward.

The relevant setting is `guest_policy`, which defines what Claude does in a channel while a Slack guest is in it. The firm's workspace stores a policy of `restrict`. With the Anthropic Terraform provider's `anthropic_beta_claude_tag_slack_workspace` resource, a `guest_policy` left out of `settings` is cleared on the first apply, and the plan does not list that change. Clearing a `guest_policy` of `restrict` can let Claude answer in the workspace's channels while a Slack guest is in them.

To avoid this, the administrator imports the workspace, runs a plan to see what is stored, and adds the stored `guest_policy` to `settings`.